**Q: I'm the admin of our Claude organization. Is there a single switch that stops our API requests from connecting to remote MCP servers?**

There is. In the Claude Console, open the **Capabilities** page and turn off **Allow access to the MCP connector**. The MCP connector is the beta feature that lets Messages API requests reach remote Model Context Protocol servers through the `mcp_servers` parameter.

The setting starts out on, so the connector is allowed until an organization admin disables it. A change can take up to an hour to apply, so allow for that delay before testing. You'll find this setting only on the Claude API, Claude Platform on AWS, and Claude Models on Google Cloud (Anthropic managed).